**Q: I regularly launch Claude Code from terminals that Claude itself spawned. How do I make those nested sessions show up in the resume list? Do I need anything for tmux?**

Set `CLAUDE_CODE_FORCE_SESSION_PERSISTENCE=1` when you start the nested session:

```
CLAUDE_CODE_FORCE_SESSION_PERSISTENCE=1 claude
```

Without it, an interactive session started inside another session doesn't appear in the session picker in terminals you opened yourself, and `claude --continue` skips it there. The variable has to be set when the session starts, so it helps with your next session. For an earlier one, run `claude --resume <session-id>` with the ID from its transcript file name, provided the session was saved.

Sessions in a tmux server that Claude started already appear in the picker.